**Using Claude citations on AWS**

*Our team runs everything on AWS, and we're still going back and forth between the different ways to reach Claude there. I'd love for answers to show which passage of a document they came from. Does that narrow our options at all?*

It doesn't narrow them. What you're describing is the citations feature, in which Claude's response carries the exact document passages that support its claims. Three Amazon platforms offer it: Amazon Bedrock, Amazon Bedrock (bedrock-runtime) and Claude Platform on AWS. On each one, citations work through the Messages API with all models, and the feature is stable. You can decide among the three on other grounds, since citation support is listed identically for them.